**Setup ran again when I synced. Bug?**

*Claude Enterprise MCP tunnel stack on Argo CD. I did a full sync for an unrelated change and the setup component ran. Also, where does it put the certificates?*

That is expected behavior. Every full sync on Argo CD runs the setup component, with two exceptions: `setup.skip` is `true` in the chart values, or you use your own server certificate.

The component writes the certificates to a Secret that has the Application's name, so an Application called `mcp-tunnel-3` gets a Secret called `mcp-tunnel-3`.

Whether repeat runs are a concern depends on who creates the certificates. With a setup token, runs after the first success make no API call. With your own CA, set `setup.skip: true` after the first sync and sync again.